Getting one answer from a containerized Claude Agent SDK agent takes two inputs: an API key and a prompt. With the Python research agent image `research-agent` from the Claude Cookbook, the key is supplied by pointing `--env-file` at `hosting/.env`, while `-e` sets an environment variable named `PROMPT` to the question.

```bash
docker run --rm --env-file hosting/.env -e PROMPT='What is the Claude Agent SDK, in one paragraph?' research-agent
```

The agent answers once and the container stops. The "Hosting your agent" recipe calls this pattern ephemeral mode and labels it Tier 1a.